Theme examples is a plugin kept under `plugins/theme-examples` in Anthropic's `claude-plugins-official` GitHub repository and released under the Apache License 2.0. It offers twenty animated scenes that are painted behind the Claude Code desktop window. A user picks a scene for a whole project or for one session. Among the scenes are a lagoon seen from above, a night reef, a koi pond, halftone sunrises, pen-plotter tides, paper gardens, a departure board and a starfield in braille dots.